**Self-test: Access Transparency events and customer-managed keys**

Background: Access Transparency on Claude Platform writes `anthropic_access` events (views of covered content by Anthropic personnel) and `cmek_preserve` events (preservation of content) to the Compliance API Activity Feed. CMEK stands for customer-managed encryption keys.

**Q1. A safety classifier processes 10,000 Messages API requests, and a reviewer then opens one of them once. How many `anthropic_access` events result?**
One. These events capture human access only. Classifiers and other automated safety systems operate without generating them.

**Q2. Can a pipeline with no human involved cause any Access Transparency event?**
Yes, one type. A `cmek_preserve` record is written when content is preserved, and either an automated safety pipeline or a human reviewer can be the initiator. Automated processing can initiate no other event.

**Q3. A CMEK organization finds an `anthropic_access` event but no matching decryption entry in CloudTrail. Is a record missing?**
Not necessarily. A cloud KMS audit log (CloudTrail, Cloud Audit Logs, or Azure Monitor) shows Anthropic's use of the key, but keys are cached for short periods. An individual human read may therefore have no distinct decryption entry.

**Q4. Which record should that organization use to count human reads?**
The Access Transparency feed, which is the per-access record. The KMS log serves as independent confirmation of key usage patterns.

**Q5. A company serves Claude to its own end users as a platform. Can it simply request Access Transparency?**
No. The feature is not available on request for platform deployments, though attaching a customer-managed key can turn it on. The company should discuss its use case with its Anthropic account representative. Separate guidance applies if it offers Enterprise Frontier Safeguards to its customers.